Which path belongs in the access rule? A wind-farm operator is moving its maintenance-log summarizer from a physical server into Kubernetes, and the developer assumes that SPIRE identities always have one fixed layout.

SPIFFE ID path conventions are defined by operators. A Workload Identity Federation rule for the Claude API compares its `subject_prefix` with the workload's SPIFFE ID as opaque text, so the value should reflect the scheme in your own registration entries. Two schemes are common:

- `spiffe://<trust-domain>/ns/<namespace>/sa/<service-account>` is the default that the `ClusterSPIFFEID` resource in spire-controller-manager emits.
- `spiffe://<trust-domain>/host/<hostname>/<service>` is common for VM and bare-metal workloads.

On the server, the summarizer might be `spiffe://prod.example.com/host/turbine-ops-1/summarizer`. In the cluster, under the default scheme, it might become `spiffe://prod.example.com/ns/maintenance/sa/summarizer`. The developer looks up the ID in the new registration entry and writes `subject_prefix` against that ID.